`enforced_spend_limit_reached` marks the one Claude API 429 that isn't retryable: the usage tier's monthly spend cap has been reached. On the Messages API, the value appears in `error.details.error_code`. Only the relevant fields are shown here:

```json
{
  "type": "error",
  "error": {
    "type": "rate_limit_error",
    "details": {
      "error_code": "enforced_spend_limit_reached"
    }
  }
}
```

Such a response has no `retry-after` header, and further attempts fail until access resumes.